The `usage` field of a Claude API response reports the exact token count for a request that declares the computer use toolset, `computer_toolset_20260801`. The commonly quoted overhead of about 4,500 input tokens for its default members is approximate and varies with the model and with whether `zoom` is enabled. For a figure ahead of time, the token counting endpoint gives an estimate before the request is sent.